**How many times will one Claude API call actually hit the network from Rust?**

*We budget outbound requests carefully. If a call through the Anthropic Rust SDK keeps failing, what's the worst case, and can I lower it?*

With default settings, the worst case is three attempts: the original request and up to two retries. `max_retries()` controls that number, and it exists at two levels. On the client builder it sets the default for every request, so `0` disables retrying altogether. On an individual call it applies to that request only:

```rust
// No retries for anything this client sends:
let client = ClientBuilder::from_env().max_retries(0).build()?;
// Up to five retries for this one request:
let message = client.messages().create(params).max_retries(5).await?;
```

The Rust SDK is in beta, and minor releases before 1.0 can include breaking changes.